**One Claude call, one span: checking the console before switching exporters**

Before wiring the Anthropic SDK to an observability platform, confirm that OpenTelemetry spans appear at all. Have your registered tracer provider, the object that builds spans and forwards them to an exporter, print to the console. Then send one Python request, such as `client.messages.create(model="claude-opus-5-6", max_tokens=1024, messages=[...])`. When you are ready to send spans to the platform, an OTLP exporter aimed at that platform takes the console exporter's place. The expected result of the console check is a single printed span, named `anthropic.messages.create`.